A slide for an internal demo of a comment-moderation helper at a local news site reads, "Anthropic keeps nothing, ever." The developer wrote it after learning that the organization's Claude API traffic runs under legacy zero data retention (Legacy ZDR).

The claim is too absolute. Under Legacy ZDR, Anthropic does not store customer prompts or responses at rest after the API response is returned, except where needed to comply with law or combat misuse. Flagged content and legal holds are outside the arrangement. They fall under retention that applies regardless of arrangement, so holding Legacy ZDR does not remove them. An accurate slide says that eligible Claude API requests are not stored at rest after the response, and names flagged content and legal holds as exceptions.